**Artifacts in Claude Code**

An artifact in Claude Code is session output published as a live, interactive page at a private URL. The page updates in place while the session continues, and you can share it. Examples include a pull-request walkthrough with annotated diffs, a dashboard built from session data, and an investigation timeline that fills in as Claude works. Every plan that includes Claude Code also includes artifacts in Claude Code.